`slack_grid_channel` is one of the settings levels under `sources.enabled` and `sources.environment_id` in the `anthropic_beta_claude_tag_slack_workspace` data source of the Anthropic Terraform provider. It holds a read-only `slack` block with Slack's own identifiers for the channel under another workspace. In that block, `channel_id` starts with `C` or `G`, such as `C0456EFGH`, and `workspace_id` is the workspace the channel is in, starting with `T`, such as `T0123ABCD`.

```text
sources.enabled.slack_grid_channel.slack.channel_id
sources.enabled.slack_grid_channel.slack.workspace_id
```